An estimator at a make-to-order machine shop is the person who knows the shop's rates. During setup she wants to know when she will be asked for them, whether she gets to check them, and where they end up.

In the onboarding interview of the Claude for Manufacturing plugin, Commercial rates is group 10, the last of ten groups. The rates are asked for, then shown to her once for a yes. After she agrees, they are saved as confirmed in the plant profile, the record where onboarding keeps the plant's answers. One exception applies: rates that are set in the environment are not saved to the profile this way. If she doesn't have the figures to hand, she can defer the group like any other, and it goes on the gaps list with the affected skills named.